Which model should an agent on Claude Platform run first, and when is it time to move up? For most agent workloads, the answer to the first question is the newest Claude Opus model at its default effort, tested against your own tasks. Moving up makes sense in two cases: the work calls for demanding reasoning or long-horizon agentic execution, or your evals still miss after you raise effort on that Opus model. The model for those cases is Claude Fable 5.2, whose data retention requirements you need to review beforehand.